Some eval criteria improve as the number falls, a count of mistakes for instance. Unless told otherwise, the hillclimb report assumes higher values are preferable and colours its deltas on that basis. To reverse the direction for one criterion, set `better` to `"lower"` on its `Metric` entry in the hillclimb/v2 `state.json`.

```json
{ "id": "mistakes", "kind": "float", "better": "lower" }
```